The spend dashboard for a warehouse scheduling agent started reporting too little after the team let their fast model consult a stronger one. The dashboard multiplies the response's top-level input and output totals by a single price.

That method misses part of the bill with the advisor tool (beta) on the Messages API. The top-level `usage` fields reflect only the tokens of the executor, the model doing the main work. Tokens from the advisor model are left out of those totals because they are billed at a different rate.

Cost tracking should read `usage.iterations`, which gives the full per-iteration breakdown. As an example, a response can show a top-level `output_tokens` of 531, made of executor iterations of 89 and 442, while an `advisor_message` iteration in the same array reports another 1612 output tokens. The dashboard has to add that advisor entry at the advisor model's rates.